A Python operations script that ends a self-hosted Claude Managed Agents session (beta) needs two IDs: the environment's and the work item's. Such a script runs away from the worker host, so nothing fills in the work item's ID for it. The example below stops the item and prints its state. Before running it, assign the ID of the item you want stopped to `ANTHROPIC_WORK_ID`.

```python
import os

import anthropic

client = anthropic.Anthropic()
work_id = os.environ["ANTHROPIC_WORK_ID"]

work = client.beta.environments.work.stop(
    work_id,
    environment_id=os.environ["ANTHROPIC_ENVIRONMENT_ID"],
)
print(work.state)
```